A Cowork session started from claude.ai on the web or on mobile runs in the cloud, in an Anthropic-managed environment. Claude Tag sessions started in Slack run there too, although a self-hosted runner pool is another place they can run. Sessions in the new projects experience belong to the same category wherever they run. For Claude Enterprise data, transcripts of all three are returned by the remote session endpoints of the Compliance API.